A developer of a travel-planning agent lets users flip between quick answers and exhaustive itinerary research. His first plan is to rewrite the system prompt on each flip, but he relies on a cached prompt prefix and wants to keep it.

Anthropic's orchestration mode pattern for the Claude API handles the flip differently. An orchestration mode is a session switch that makes parallel subagent work the default, and it is turned on and off by mid-conversation system messages, which are system messages placed within the conversation. The top-level `system` field is left alone for the entire session, so the cached prefix remains intact. In the Python example it is a fixed constant:

```python
SYSTEM_PROMPT = (
    "You are a helpful general-purpose agent. Answer the user's request directly."
)
```

Before adopting the pattern, he confirms that his model and platform support mid-conversation system messages, since the toggle depends on them.